An obituary-drafting tool for a local newspaper needs two numbers: how big a prompt is before an editor clicks send, and what the finished call really consumed. The developer estimates both by dividing character counts.

The Anthropic Python SDK supplies each number from a different place. Ahead of the request, `client.messages.count_tokens(...)` counts the tokens, and `input_tokens` on its result gives the figure. Afterward, the `usage` property on the `client.messages.create(...)` response reports the exact usage, covering both input and output tokens.

```python
messages = [{"role": "user", "content": "Draft an obituary from these notes."}]

count = client.messages.count_tokens(model="claude-opus-5-6", messages=messages)
print(count.input_tokens)

message = client.messages.create(
    max_tokens=1024, messages=messages, model="claude-opus-5-6"
)
print(message.usage)  # shaped like Usage(input_tokens=25, output_tokens=13)
```

The first value drives the preview shown to the editor, and the second goes into the record of the completed request.